Claude users who want insights from an autonomous AI analyst can find a plugin described in those terms in the Claude marketplace. That plugin is Orion by Gravity. Its marketplace page, claude.com/marketplace/plugins/orion, carries the line "Get insights from your autonomous AI analyst" and offers the option to add the plugin to Claude.